**Q: Which environment variables does a Zoom Meeting SDK app normally need in its `.env` file?**

The Zoom plugin for Claude, found in the `partner-built` folder of Anthropic's knowledge-work-plugins repository on GitHub, answers this in its meeting-sdk skill. That skill's environment-variables reference names six standard `.env` keys:

- `ZOOM_SDK_KEY`: signature issuer identity, required
- `ZOOM_SDK_SECRET`: signature generation secret, required
- `ZOOM_MEETING_NUMBER`: meeting to join or start, required per flow
- `ZOOM_MEETING_PASSWORD`: meeting passcode, conditional
- `ZOOM_ROLE`: signature role, conditional
- `ZOOM_ZAK`: host authorization token, host flows only

Only the first two are marked as required outright. The reference lists the generated signature, `MEETING_SDK_JWT`, separately as a runtime-only value, so it is not one of the six.